Five more months of reliable knowledge and a base price 20% lower are what separate the current Fable model from the legacy Claude Fable 5. The knowledge cutoff goes from January 2026 to June 2026, and the input / output price per million tokens drops from $10 / $50 to $8 / $40. The model offering this is Claude Fable 5.2. A developer comparing the pair on Claude Platform finds equal 1M context, equal 128K max output, always-on adaptive thinking in both, and the same `high` default effort.